**Adding a function's output to the conversation in Python**

Your time function has returned `15:04:22`, and that value now has to join the history that goes back to the Claude API. Wrap it in a block of type `tool_result`, set `tool_use_id` to the `id` of Claude's request (held in `tool_use`), and mark `is_error` as `False` because the run succeeded. Put the block in a message with the `user` role, then add that message to the list with `messages.append`.

```python
messages.append({"role": "user", "content": [{"type": "tool_result", "tool_use_id": tool_use.id, "content": "15:04:22", "is_error": False}]})
```